To get multi-AZ, redundant configurations for a production workload on AWS, where AZ stands for Availability Zone, the user specifies "production-ready". Those configurations are not the starting point: the default is a minimal, dev-sized setup, and the phrase replaces it. This choice between the two setups is offered by the Claude marketplace plugin Deploy on AWS.